**What parallel tool use means for response-handling code**

Parallel tool use lets Claude call more than one tool in a single Messages API response. For an application that declares several tools, this rules out the assumption of one call per response. Each call is a `tool_use` block, and a response can contain several of them, so the handling code should go through all of the response's blocks instead of stopping at the first call it finds. Every call that it reads is then answered with a `tool_result` block.